# Annotated example: the sign-in parameters for a team wiki

A team wiki wants to show each visitor's name and email address after the visitor signs in with Claude. Signing in with Claude is in beta on Claude Platform, so the endpoints and parameters shown here can change. This Python fragment prepares the parameters that are particular to sign-in. The remaining authorization request parameters are not shown.

```python
import secrets

sign_in_params = {
    "scope": "openid email profile",
    "nonce": secrets.token_urlsafe(32),
}
```

**The `scope` line.** This parameter is required and takes one or more sign-in scopes. `openid` produces an ID token, which identifies the person who signed in. `email` puts their email address in that token and `profile` puts their name in it, and each of the two depends on `openid`. The fourth scope, `offline_access`, isn't requested here. Both client types may ask for any of the four.

**The `nonce` line.** A `nonce` is a recommended random value with a ceiling of 512 characters. `auth.claude.com` returns it in the ID token, so the wiki keeps its copy and checks the returned value against it.

**What is absent.** The fragment has no `connection_type`, `connection_auth_target`, or `user_profile_id`, since sign-in doesn't use them.

**Where the values go.** In a standard authorization request, they join the query string of the `authorization_endpoint`, `https://auth.claude.com/oauth/authorize`. In a pushed authorization request, they go in the body sent to the `pushed_authorization_request_endpoint`, `https://auth.claude.com/v1/oauth/par`. The later token request goes to the `token_endpoint`, `https://auth.claude.com/v1/oauth/token`.